**Refining a summary, processing the same text twice**

Daniel runs a small newsletter and wrote a script on the Claude API. It asks Claude to summarize a long city council transcript, and then he asks for a version with more focus. That second request carries three messages: the original request with the full transcript, Claude's summary, and the new instruction.

Because the transcript is in the follow-up again, and because Claude discarded its earlier work, Claude has to repeat all the preprocessing on content it analyzed moments ago. It tokenizes the text again, creates the embeddings again and adds the context again.

This repeated work is the inefficiency that prompt caching solves. With prompt caching, Daniel's first request saves the preprocessing in a cache, and the follow-up reads it from there, so it executes more quickly and he pays less for the cached portion.